Not knowing how many emails a campaign needs is no obstacle, because Claude is directed to recommend a count based on templates for each sequence type when the user leaves it out. Preferred spacing, such as "every 3 days" or "weekly", can likewise be omitted. So can extra background: offers, calls to action or landing pages, content assets like case studies, product features and competitor differentiators. All of these are optional inputs to the email-sequence skill in the Marketing plugin of Anthropic's knowledge-work-plugins repository.